Before you can check that Anthropic has not removed or rewritten a committed Access Transparency event, you must be able to read the log, recognize it as yours and remember what you saw last time. Reading takes a Compliance Access Key scoped to `read:compliance_activities`. Recognizing it takes the organization UUID shown in the Claude Console, because the API under verification is not an acceptable place to get it. Remembering takes a durable location for the most recently verified signed checkpoint. Those are the prerequisites for using the Access Transparency transparency log, a beta part of the Compliance API.